A robotics company runs simulations in its own Google Cloud project and hosts the agent's worker there. For convenience, tool calls execute on the same machine as the worker, with the same network access. Sending new firmware to a test robot requires an engineer's confirmation, and the team considers the matter closed.

There is a gap. In Claude Managed Agents with async tools (beta, header `managed-agents-2026-04-01`), the agent calls its tools from scripts, and a script can act with any credential within its calls' reach. A script whose calls can use a self-hosted worker's Google Cloud or AWS credentials can confirm its own call, including the firmware one.

The fix is placement: run tool calls where they can reach neither the worker's cloud credentials nor the cloud metadata server. The same rule applies to a worker on AWS.